# Architecture decision record: tools for the inventory agent on Claude Haiku 5.5

**Context.** The agent updates stock levels in a desktop program and checks supplier prices on websites. On Claude Haiku 4.5 it did both through computer use, with the `computer_20250124` tool. Claude Haiku 5.5 answers that tool with a 400 error.

**Decision 1: desktop work moves to the toolset.** The `tools` entry becomes:

```json
{"type": "computer_toolset_20260801"}
```

We stop sending the `computer-use-2025-01-24` beta header. We also carry out the request and agent-loop changes listed for migrating from `computer_20251124`; swapping the entry is not the whole job. Our sandbox has no zoom implementation and the toolset enables zoom by default, so we add `"configs": {"zoom": {"enabled": false}}`.

**Decision 2: supplier sites use the browser use tool.** `browser_toolset_20260801` is built for tasks inside webpages. It was not an option earlier, since Claude Haiku 4.5 lacks support for it.

**Decision 3: streaming is configured tool by tool.** Our own stock-update tool relies on fine-grained streaming. It gets `eager_input_streaming: true`, and the `fine-grained-tool-streaming-2025-05-14` beta header is removed, because that header next to a toolset entry produces a 400.

**Consequences.** Large screenshots can cost more. Claude Haiku 5.5 is on the high-resolution image tier and downscales only above 2,576 pixels on the long edge or 4,784 visual tokens. Claude Haiku 4.5 and earlier Haiku models, on the standard tier, downscale above 1,568 pixels or 1,568 visual tokens. At 2,000 by 1,500 pixels, an image takes about 2.5 times the visual tokens it did on Claude Haiku 4.5.